**Since my Claude Managed Agents sandbox is self-hosted, is `/mnt/memory/` the real home of my memory store?**

No, it's a working copy. Anthropic hosts memory stores along with their version history, even when the sandbox runs on your infrastructure. When a session attaches a store, your worker places a copy under `/mnt/memory/`, holds it for the time that it serves the session, and syncs changes back to the hosted store. A store attached with `read_only` access is the exception, since the worker uploads nothing from its directory. The worker removes the copy once it finishes with the session, so don't treat that path as permanent storage. Self-hosted sandboxes are in beta.